# Questions developers ask in their first week with Claude Managed Agents

**Where does the agent actually run?** In two places. Claude Managed Agents, which is in beta, runs the agent loop on Anthropic's orchestration layer. It also provisions one container per session as the agent's workspace, and the tools execute there: bash commands, file operations and code.

**Can I start a session without creating an agent first?** No. Every session references a `/v1/agents` object that already exists. The required order is agent once, session on every run: create the agent, store its ID, and reuse that ID each time.

**Why are agents and sessions separate objects?** The reason is versioning. An agent is a persisted configuration, and each update that changes it produces a new immutable version. A session pins to one version at the moment it is created.

**What does that give me in practice?** You can tweak the prompt or add a tool without breaking sessions that are already running. You can roll back when a change makes results worse, and you can A/B test two versions side by side. All three depend on one long-lived agent, so none of them works if your code calls `agents.create()` fresh on every run.

**Can I put the system prompt in the `sessions.create()` call?** Not as a top-level field. `model`, `system` and `tools` are fields of `agents.create()`. When a single session needs different values, use an override of the agent configuration for that session.